A developer securing deploys for an auction-catalog description writer first thinks of comparing each GitHub token's subject line to a fixed string. GitHub Actions writes the subject in more than one format, though, which makes it a poor thing to match.

Anthropic's documented `anthropic_federation_rule` example, for the Terraform provider on the Claude API, matches individual claims. This block accepts runs started by a push to the main branch of one repository:

```hcl
match = {
  claims = {
    repository_id       = var.github_repository_id
    repository_owner_id = var.github_repository_owner_id
    ref                 = "refs/heads/main"
    event_name          = "push"
  }
}
```

Both variables are declared as strings that hold numeric IDs. This command prints the repository's ID first and the owner's ID second, once the repository's full name replaces `example-org/research-agents`:

```bash
gh api repos/example-org/research-agents --jq '.id, .owner.id'
```